**`clear_tool_uses`**

`clear_tool_uses` is one of the two clearing edits in context editing, the beta Claude API feature for pruning stale conversation content. It removes older tool results and puts a short placeholder where each one stood, so the model still knows that the call happened. In the Anthropic Python SDK, the edit is passed with the versioned type `clear_tool_uses_20250919`, where `MODEL` and `messages` are the application's own values:

```python
r = client.beta.messages.create(
    model=MODEL,
    max_tokens=2048,
    messages=messages,
    betas=["context-management-2025-06-27"],
    context_management={
        "edits": [
            {
                "type": "clear_tool_uses_20250919",
                "trigger": {"type": "input_tokens", "value": 150_000},
                "keep": {"type": "tool_uses", "value": 1},
            },
        ]
    },
)
```